Half-finished wall texts were reaching a museum's print queue. The pipeline released an agent's exhibition labels the moment the first review ended, whatever that review said.

The fix lies in reading the verdict. With Claude Managed Agents (beta), an outcome sent as `user.define_outcome` makes a separate grader score each iteration against a rubric and emit `span.outcome_evaluation_end`. When `result` is `satisfied`, the session goes `idle` and the outcome is terminal, so the labels can move on. When `result` is `needs_revision`, the agent starts another iteration by itself, and the client just keeps listening without sending a "keep going" message.

In Python, with the event's JSON as a dictionary:

```python
def ready_to_print(event):
    return (event["type"] == "span.outcome_evaluation_end"
            and event["result"] == "satisfied")
```

The remaining results (`max_iterations_reached`, `failed` and `interrupted`) do not mean that the rubric was met, so they need separate handling.